A warehouse-inventory agent has to reach its model through a company proxy that takes requests in Amazon Bedrock's InvokeModel format, with the model ID in the URL path. The developer, who runs a self-hosted Claude Managed Agents server, wonders how one address can cover several models.

The `gateway` provider with `format: bedrock-invoke` handles this. The setting `inference.gateway.url` is the gateway's model route, and the placeholder `{model}` marks where the model ID goes. The URL must be `https://` and must end in `/invoke`.

```yaml
inference:
  provider: gateway
  gateway:
    url: "https://llm-gateway.example.com/v1/model/{model}/invoke"
    format: bedrock-invoke
    model_map:
      claude-opus-5-6: "us.anthropic.claude-opus-5-6"
      claude-sonnet-5: "us.anthropic.claude-sonnet-5"
```

The `model_map` entries give the IDs that the gateway expects for `claude-opus-5-6` and `claude-sonnet-5`. This excerpt leaves out the `inference.credentials` block, which tells the server where to get the gateway's key.